**Zoom Whiteboard MCP tool catalog**

Zoom Whiteboard MCP is the MCP (Model Context Protocol) server for Zoom whiteboards that the Zoom plugin, a partner-built Claude plugin in Anthropic's knowledge-work-plugins repository, documents in its tools reference. According to that reference, the server exposes eight tools, listed in this order:

```
create_a_whiteboard_for_brainstorming
list_whiteboards
create_a_whiteboard
get_a_whiteboard
create_a_whiteboard_by_script
update_a_whiteboard_metadata
create_a_whiteboard_for_meeting_summary
create_a_whiteboard_for_strategy_analysis
```

The catalog gives each tool a purpose and a note on how the plugin's guide covers it.